# Troubleshooting: Claude Tag doesn't answer in a Slack channel

Claude Tag is Claude working in Slack channels. When one channel gets no useful reply to a mention, check the settings that decide where it answers. A scope is the Slack page (the organization-wide root), a workspace, or a channel.

**A switch is off.** Look at Enable Claude Tag in this channel, Enable Claude Tag in this workspace, and Enable Claude Tag in Slack on the Slack page. Switching a scope off stops Claude Tag there, although a workspace or channel holding its own On value keeps running when the scope above is off. Team-plan admins usually find no per-scope switches (exceptions exist), only Enable Claude Tag in Slack, labeled Enable Claude Tag on Default Slack on the earlier admin page. It covers the channels of all connected workspaces together.

**The reply is a retirement notice.** The Claude Tag version under Advanced is still Legacy, the earlier per-user Claude in Slack. The current choices are New and Inherit, which uses the parent scope's value.

**The channel includes a Slack guest.** Claude Tag stays off there until How should Claude work in channels with guests is set to Channel only or Full access. Both options let guests read its posts.

**The channel is shared with another company.** Slack Connect channels follow that same guest setting, and its default, Restrict, keeps Claude Tag silent in them. Opening a scope to guests therefore makes it answer in its Slack Connect channels as well.

**The channel spans Enterprise Grid workspaces.** Claude Tag won't answer if those workspaces are paired to different Claude organizations, and it does answer if they all pair to yours. With one workspace paired to no Claude organization, it can answer when the app is installed for the entire Slack organization.